**Q: What information does Claude actually have to work with when I message it one-on-one in Claude Tag?**

In a Claude Tag direct message (DM), Claude draws on three sources. The first is your daily tools, meaning your calendar, email, and files, which it reaches through your own connectors (the links between your Claude account and those tools). The second is information across the workspace: Claude can search any public channel when you name it. The third is whatever you bring to the conversation yourself, including file attachments, images, and text pasted into the thread. Systems connected to a team channel, like a CRM or tracker, are not among these sources in a DM.